A developer wiring up customer-paid Claude usage for an accounting add-on gets through the approval page with a test user. The final step, trading the code for tokens, then fails with `unauthorized_client`. He starts rereading the code that builds the PKCE verifier.

The app's setup is the likelier place to look. In Linked billing (Claude Platform OAuth, beta), `unauthorized_client` from the code exchange at `https://auth.claude.com/v1/oauth/token` usually means one of three things: the app has no operator service account (the identity your back end sends billed requests as), the app has no default workspace, or that workspace is archived. An app set up for Linked billing needs client authentication, an operator service account and a default workspace, so check each one. A wrong verifier or redirect URI produces a different error, `invalid_grant`.